**Hello! My response class has a convenience getter that only my app uses. Must I make it private so it stays out of the schema for Claude's structured outputs? (Java SDK)**

It can stay `public`. By default the Claude Java SDK includes `public` fields and `public` getters in the schema it derives, and Jackson's `@JsonIgnore` excludes one of them.

```java
import com.fasterxml.jackson.annotation.JsonIgnore;

static class Contact {
    public String firstName;
    public String lastName;

    @JsonIgnore
    public String getDisplayName() { return firstName + " " + lastName; }
}
```

The schema for `Contact` holds `firstName` and `lastName` only. The same annotation works on a `public` field. Watch how many members you ignore: every class must define at least one schema property. If `@JsonIgnore` is on all `public` members and nothing else produces a property, you get a validation error.